Inference hooks, which Anthropic released in beta for Claude Enterprise on August 5, 2026, gives an organization's compliance team a place to inspect content and enforce policy before Claude receives it. It applies to two kinds of content: every prompt, and every tool call response, which is the output a tool returns after Claude calls it. Coverage spans Claude Enterprise surfaces, among them chat, Claude Code and Claude Cowork.